**Q: My Server Card lists several remotes, some with placeholders in the URL. How does the MCP Inspector decide which one I'm connected to?**

It matches by URL. Each remote in a Server Card (the JSON document describing how to reach a remote MCP server) has a URL that may contain `{var}` templates. A remote matches when its URL, with those templates filled, equals the URL you're connected to. The Inspector then compares the matching remote with the live connection on transport type.

When none of the remotes match, the Inspector records that as a difference of its own. You'll find the result in the differences table of the Server Card section in **Connection Info**, shown by the web client since 2.21.0 for Streamable HTTP or SSE connections.